**Thinking blocks and fallback credit**

Thinking blocks are worth checking first when a retry in Claude's fallback credit beta (`fallback-credit-2026-07-01`) is rejected as a mismatch even though both bodies look equal. The retry carries a token from an earlier refusal, and the API compares the retry with the request that was refused. If application code removed thinking blocks before sending the retry, that comparison can fail with this error:

```text
fallback_credit_token: request body (including render-shaping fields such as tool_choice/thinking) does not match the original refused request
```